**Accumulating a `BetaMessage` from a stream in Java**

Java code that streams from the Claude API and needs a `BetaMessage` at the end, rather than a `Message`, has a helper of its own in the Anthropic Java SDK. Its usage matches that of `MessageAccumulator`, where events are recorded through `Stream.peek()` on a synchronous stream or inside `subscribe()` on an asynchronous one, and the result is collected afterward. The helper for the beta type is named `BetaMessageAccumulator`.